Simply deleting a resource block destroys what it describes: a Claude Tag channel is removed irreversibly with its sessions and memory, and a Bundle target's Bundle is detached. When the goal is only to end Terraform's management of `anthropic_beta_claude_tag_slack_channel` or `anthropic_beta_claude_tag_bundle_target`, choose one of two other paths. You can drop the resource from state with `terraform state rm` and then erase the block, never the reverse. Or you can use a `removed` block. Claude Tag's API is in beta, for Claude Enterprise organizations only.